**Sharing user profiles between organizations**

User profile sharing lets one organization use the end-customer profiles created by another, and your Anthropic account team can set it up. It matters because, outside Microsoft Foundry, the ID check can fail when a request comes from a different organization than the profile does. The response is a `400` of type `invalid_request_error`. Owning both organizations doesn't exempt you: a Claude API organization and a Claude Platform on AWS organization count as two.